**`group`, `usage` and `cost` on Usage and Cost Analytics API rows**

`group` holds a row's dimensions, and `usage` or `cost` holds its metrics, in the beta Usage and Cost Analytics API. Every row also has its own `starting_at` and `ending_at`, and rows arrive ranked by `order_by`. This replaces the layout of the legacy Claude Enterprise `usage_report` and `cost_report`, which return time buckets oldest first, empty ones included. The metric and amount fields, the user `actor` fields and `data_refreshed_at` carry over from those reports.